A procurement analyst at a cryptocurrency exchange has been asked to shortlist customer service vendors, and his first filter is simple: does the vendor already serve companies like his? For Lorikeet, a platform of AI agents for customer concierge service with a plugin in the Claude marketplace on claude.com, the listing gives an answer in the company's own voice. It reads: "Our customers include global FinTech, HealthTechs, crypto marketplaces, and other complex businesses." Crypto marketplaces are named explicitly, so the analyst can record that Lorikeet claims customers in his sector, alongside global financial technology companies and health technology companies. The statement gives categories of customer, ending with the broad group "other complex businesses". He marks it in his notes as Lorikeet's own statement about who uses its platform.